One Python service at a construction software firm handles jobs of very different weight, from renaming a drawing file to untangling a schedule with forty dependent tasks. The developer wants a dial that decides how hard the model works on each one.

On Claude Opus 5.6, that dial is the effort level, which controls how much the model thinks. It goes in the `output_config` parameter of a Messages API request and has five values: `low`, `medium`, `high`, `xhigh` and `max`. A request that names no level gets `medium`, the default. The service can pick a level per job and pass it along:

```python
effort = "xhigh" if is_schedule_job else "low"

response = client.messages.create(
    model="claude-opus-5-6",
    max_tokens=16000,
    output_config={"effort": effort},
    messages=[{"role": "user", "content": job_text}],
)
```